Narration during a skill recording means talking through the task while Cowork in Claude for Mac captures it. It gives Claude context that the screen alone cannot provide, such as why the user skips a step or how they choose between two options. To narrate, leave the microphone on. The microphone control can mute it or select a different input. Skill recording is available on the Pro, Max, Ultra, and Team plans.